**Q: A long Bash command from my Claude Code mod got killed with "Ended instead of moving to the background". I thought timed-out commands moved to the background?**

Not in this situation. It happens when a foreground Bash or PowerShell command started through `$.tool.call` was already running when the user stopped the turn, and it then reaches its timeout before the user's next input. Claude Code stops the command at the timeout. The call resolves with `isError` set, and the output includes this line:

```
Ended instead of moving to the background: plugins' input is held, by a Stop or by the host's limits.
```

Keep the call's arguments and run it again after the user's next input, from a `turn.complete` hook. This behavior requires Claude Code v2.1.304 or later.